Ralph Loop is a development methodology based on continuous AI agent loops. The README of Anthropic's Ralph Loop plugin for Claude Code quotes Geoffrey Huntley's description, "Ralph is a Bash loop", and explains it as a simple `while true` that repeatedly feeds an AI agent a prompt file, allowing the agent to improve its work iteratively until completion. The method is inspired by the Ralph Wiggum coding technique, named after the character from The Simpsons, and it embodies persistent iteration despite setbacks.